A research notebook tool lets scientists keep a single conversation going through a very large number of exchanges. After a routine that trims old notes runs, caching degrades, and the developer asks the API where the prompt diverged. The answer is only `unavailable`.

Cache diagnostics on Claude's Messages API, which compares a request with the one named in `diagnostics.previous_message_id`, has a comparison horizon. In very long conversations where the only change sits deep in the message list, `cache_miss_reason.type` might be `unavailable` instead of a precise location. The request itself was processed normally. The same type also appears when another prompt-affecting parameter differs, such as `tool_choice` or `thinking`, so the developer should keep those constant. If the result persists, manual prompt caching troubleshooting is the next step, including a check that history is only appended to.